The Claude's connectors tab in Claude Tag gives broad reach to the first credential added for a service. For Asana, as for other services, that first credential is on in every workspace and channel as soon as it is saved. An admin who wants the connector to apply in fewer places needs to deal with that before clicking **Connect**, the button that saves the connector.